**Is `10` ten seconds in every SDK?**

*Our team has workers in three languages and a shared config value of 10 for the memory sync gap. Can we feed that number straight into each `EnvironmentWorker`?*

Convert it per language first. For self-hosted Claude Managed Agents (beta), the option that sets the shortest time between memory store syncs has its own name and its own way of expressing time in each SDK. A 10-second interval is written like this:

| SDK | Option | Value |
| --- | --- | --- |
| Python | `memory_sync_interval` | `10` |
| TypeScript | `memorySyncIntervalMs` | `10_000` |
| Go | `MemorySyncInterval` | `10 * time.Second` |

Only Python takes the bare number of seconds. Whichever SDK you use, the default is 15 seconds and the minimum is 5 seconds.